**Slack's audit log says Claude joined one of our channels, but the inviter field is empty. Did we set something up wrong?**

No, nothing is misconfigured. Claude Tag, Anthropic's Claude app for Slack, performs some channel joins itself, using its own `channels:join` permission. Slack's audit log attributes such a join to the Claude app and records no inviter.

This happens even when a person triggered the join. If a member selected **Add to channel** or **Approve and post** in a direct message with Claude, that selection is not visible in Slack's log, so the entry looks as if nobody asked. A join caused by an auto-join channel pattern that an admin set appears the same way.